**The self-improving Text to SQL pipeline on a salary-ratio question**

The self-improving pipeline in the Claude Cookbook guide "Text to SQL with Claude" (September 23, 2024) executes Claude's SQL and retries on errors. The guide's Python setup sets `MODEL_NAME = "claude-sonnet-5-5"` and uses a SQLite test database. Asked for each department's ratio of highest to lowest salary, limited to ratios above 3, the pipeline succeeded on attempt 1 in the guide's displayed output:

```sql
SELECT
    d.name,
    MAX(e.salary) / MIN(e.salary) as salary_ratio
FROM
    departments d
    JOIN employees e ON d.id = e.department_id
GROUP BY
    d.id, d.name
HAVING
    MAX(e.salary) / MIN(e.salary) > 3;
```